**The appended `assistant` and `user` messages for an untrusted file**

A self-written tool call is a pair of messages that the application adds to a Claude API conversation when an untrusted file loads or changes. It comes after the next user message. First is an `assistant` message containing a `tool_use` block, and second is a `user` message whose `tool_result` block carries the file's text. An application that prefers not to build this pair can tell Claude to read the file with a tool, keeping the file's text out of that instruction.